**Claude says "Couldn't reach the MCP server," but my logs show its request arriving. My auth server's logs are completely empty. So is it a network problem?**

That pattern commonly points to an OAuth discovery failure. Your remote MCP server receives the initial request and the authorization server sees no traffic when both discovery paths fail: your `401` carries no `WWW-Authenticate: Bearer resource_metadata=…` header, and the well-known paths on the MCP server's origin return `404`. Lacking protected resource metadata to read, Claude never learns where the authorization server is.

Add the pointer to your `401`:

```http
HTTP/1.1 401 Unauthorized
WWW-Authenticate: Bearer resource_metadata="https://mcp.example.com/.well-known/oauth-protected-resource"
```

The URL can be any HTTPS location that serves the JSON document.